**Q: A colleague told me the full mode of the clinical-trial-protocol-skill stops so you can read the draft before the final document gets made. True?**

Your colleague is right. In Full Protocol mode, the clinical-trial-protocol-skill from Anthropic's anthropics/life-sciences repository pauses after Step 4, the Protocol Operations step that writes sections 9-12, so that you can review the draft protocol. The final protocol document is generated when you are ready. The mode guides you through Steps 0-5 sequentially. It does everything that Research Only mode does (collecting intervention information, researching similar trials, finding FDA guidance and regulatory pathways) and adds the generation of all protocol sections and the professional protocol document.